**Quick math check: we spend $10,000 a month on standard-tier Claude API requests, so batching saves up to $5,000. Correct?**

That holds only if nobody is waiting on any of those responses. The batch savings ceiling is 50% of standard-tier spend on requests whose results can arrive later, and batch processing adds latency. Traffic with a person waiting on the answer stays out of the calculation. If, say, $3,000 of your $10,000 goes to work that can wait and $7,000 serves people in real time, the ceiling is $1,500. Split the spend first, then halve the portion that can wait. Confirm the current batch discount on the Pricing page, and check that your platform supports batch processing before counting on it.